**Odd result in testing: I removed my own second account from the Sign in with Claude tester list, yet the token my back end stored for it was still accepted. Bug?**

That's within expected behavior. Removing an address from the app's **Test users** list doesn't guarantee that earlier tokens stop working. Tokens your app already holds for that person might remain usable until they expire, so don't count on removal as instant revocation.

What removal does affect is new sign-ins. While the app is in testing, someone who isn't on the list sees a message that the app is in testing, and your app receives `access_denied` if they return to it. Sign in with Claude is in beta, and this behavior can change.